**Aggregator vs. subregistry in MCP: what's the difference?**

A subregistry is one kind of aggregator. An aggregator is any downstream consumer of the MCP Registry that provides additional value, such as a server marketplace. It becomes a subregistry when it also implements the OpenAPI spec defined by the MCP Registry, published at https://github.com/modelcontextprotocol/registry/blob/main/docs/reference/api/openapi.yaml.

Implementing that spec lets clients, such as MCP host applications, consume the subregistry's server metadata through a standardized interface. If you want host applications to read your catalog that way, acting as a subregistry is the fit. The spec also allows custom metadata through the `_meta` field. The MCP Registry is in preview, so breaking changes may occur before general availability.